An e-commerce analytics team shares a Microsoft Foundry resource with other groups, and its administrator named the team's Claude deployment `team-a-opus`. The team's reporting agents run on a self-hosted Claude Managed Agents server and name the model `claude-opus-5-6`. The server's requests aren't addressed to the deployment that the administrator created.

Each Foundry request names a deployment, and the server uses the model ID as that name. It is therefore asking for a deployment called `claude-opus-5-6`. When a deployment has a different name, map it with `inference.model_id_overrides` in the settings file:

```yaml
inference:
  provider: foundry
  foundry:
    resource: my-resource
  model_id_overrides:
    claude-opus-5-6: team-a-opus
```

The key is the Claude API ID and the value is the deployment name, so the agent definitions stay as they are. Both sides must refer to the same model, because the server builds each request for the model that the agent names.